**After running `/code-review` in Claude Desktop I have a pile of findings. Do I have to click into every single one, or is there a way to hand them all back to Claude?**

You can hand them back in one click if the session is a local, SSH, or WSL session. In those sessions, the Code tab of Claude Desktop shows the results of `/code-review` as a **Code review** card, with the findings organized under the files they concern. The card's **Apply fixes** button asks Claude to fix whichever findings remain open.

In a session of another type, or whenever you'd rather type, ask Claude in the prompt box to fix what the review found. That request is available in any session.